**Q: I just added the Design plugin for Claude. Which slash command do I use to get specs for engineers, and is there one for making sense of user research?**

There is a skill for each job. Use `/design-handoff` when you have a design and need developer handoff specs generated from it. Use `/research-synthesis` when you have user research and want Claude to synthesize it into themes, insights and recommendations. Both ship with the Design plugin, so adding the plugin gives you both. A quick way to choose is by what you start with: a design headed to developers goes to `/design-handoff`, and user research that needs organizing goes to `/research-synthesis`.